**The API key requirement for the Claude API**

A valid API key is what a developer needs in order to make requests to the Claude API. The requirement also covers a test request that is sent only to check connectivity. For that reason, creating an API key is the first of the three steps in verifying a connection, ahead of making the test request and checking whether it succeeded.